`limits.model_call_timeout` and `limits.stream_idle_timeout` are the pair of self-hosted Claude Managed Agents limits that come up in model gateway troubleshooting. The first defaults to 20 minutes, and it is the value that the read timeouts of the gateway and its proxies should match when replies don't stream. The second defaults to 5 minutes and applies to streamed replies: if gateway buffering holds a reply past it, the server retries until the turn fails, and each attempt might be billed.